**The `respond_by` field of a compliance review notice**

`respond_by` is a date-time string or null on each notice returned by `GET /v1/compliance/review/notices` in the Claude API's beta Compliance API. It gives the time by which Anthropic asks for an answer, and it is null when there is no deadline. Two cautions apply. Missing this time changes nothing on a case, and the time to respond to a case can end before `respond_by`.